Merely connecting to a malicious endpoint has been enough to trigger critical flaws in local bridges, the components that link stdio clients to remote Model Context Protocol (MCP) servers. A web page has likewise been able to exploit developer tools that were listening on a local port. The lesson of these cases is that software can be genuine and untampered and still let an attacker in, a threat described as a vulnerable server or bridge.